Thinking blocks inside recent turns do not automatically remain valid once an application summarizes the earlier part of a conversation. When the model has preserved thinking and the application returns thinking blocks to it, their validity lasts only as long as the conditions for kept thinking are met. Developers meet this rule when using keep-tail compaction, the Claude Messages API beta (header `compact-2026-09-04`) in which older messages become a summary block and the latest turns follow that block verbatim.